**Q: My eval for a Claude coding agent already checks results in code: tests, files, whether the diff applies. Is there still any place for a model as grader, or should I drop that idea?**

There is a place, and it is narrow. When an agent acts on an environment, programmatic checks on the end state (what the agent left in its workspace) are the base of the score. Add an LLM judge on top only for matters of taste that a check can't see, such as how readable the code is, how minimal the diff is, or how good the PR description is.

The judge can work from a rubric, scoring against written criteria, or pairwise, comparing two outputs. Anything code can verify, such as passing tests, stays with your existing checks.